**Handling repository work without leaving Slack**

A team that wants code questions answered in a Slack thread, named pull requests followed, and chores returned as draft pull requests can get all three from Claude Tag. Someone writes to `@Claude` in the channel, and Claude reads the GitHub code, tracks the pull request, or prepares the change. One condition applies to every such request: an admin must have granted the repository for that Slack channel, because Claude Tag does not work with repositories outside the grant.